**When the `claude -p` trust behavior applies to a remote session**

Claude Code has a set of behaviors for `claude -p` in a folder that was never trusted: `.mcp.json` servers connect without asking, for instance, and a `headersHelper` doesn't run. One other kind of session can fall under the same set. If you haven't trusted a subfolder or its repository, and that subfolder sits inside the directory that `claude remote-control` serves, a Remote Control session started there follows those rules.